An investigator reviewing claims from Washington, DC asks how much weight to put on the recorded document references for the District's Medicaid manuals. The `STATES.md` checklist, which the fraud-detection skill in Anthropic's anthropics/healthcare repository uses to track its scrape of state Medicaid policy, carries a caveat for DC. The site dc-medicaid.com returned SERVFAIL, a DNS lookup failure, at crawl time. The row is marked browser-only, and the document IDs came from cache.

The row describes the policy of DHCF as two parts: about 15 MMIS billing manuals organized by provider type, addressed as `getDocument/<id>`, and DCMR Title 29 rulemakings on dhcf.dc.gov. It also lists two gaps the investigator may meet. Non-emergency medical transportation (NEMT) is brokered, with MTM named, and DC has no standalone Lab manual.